Marta's monorepo has a CLAUDE.md explaining that the `legacy/` folder is retired. Her research skill keeps citing files from it anyway, as though it never read the project notes.

It didn't. The skill sets `context: fork` with `agent: Explore`, so Claude Code runs it in the built-in Explore subagent. Explore and Plan start without CLAUDE.md and git status to keep their context small. A forked skill on Explore begins with the `SKILL.md` content and the agent's own system prompt, and none of her CLAUDE.md files. Everything the task needs belongs in the skill:

```yaml
---
name: deep-research
description: Research a topic thoroughly
context: fork
agent: Explore
---

Research $ARGUMENTS thoroughly. Ignore the legacy/ folder; it is retired.

1. Find relevant files using Glob and Grep
2. Summarize findings with specific file references
```